**Three async exports in flight at once, plus a `cancel_export` tool that takes a job number. How does Claude know which number is which?**

It learns the numbers from you. With async tools on the Claude API, the running result (the first `tool_result` for a call, with `"status": "running"`) should include whatever identifies the work. Claude needs that ID when another of your tools accepts one, as your cancel tool does.

```json
{
  "type": "tool_result",
  "tool_use_id": "toolu_01",
  "content": "Started job 47. The export is still running.",
  "status": "running"
}
```

Because several calls are running together, repeat the job ID in each late result, the `tool_result` that you send afterward for the same call. That can help Claude tell which call the output belongs to.